**Questions and Answers: What `ai-readiness` Looks For at Each Company**

These questions concern the `ai-readiness` skill in the private-equity plugin of Anthropic's anthropics/financial-services repository.

*What does Claude know about a company before it suggests anything?*
From quarterly updates, board decks and financials, it has extracted the sector, revenue, headcount by function, tech stack mentioned, and any AI or automation initiatives already in flight.

*How many ideas does each company get?*
The skill asks for the top 2-3 leverage points per company.

*Which area tends to move first?*
Back-office work, which the skill calls usually the fastest to pilot. It covers invoice processing, AP/AR matching and expense categorization. It also covers contract abstraction for vendor agreements, leases and customer MSAs, and month-end close tasks: reconciliations, flux commentary and first drafts of lender reporting.

*What about sales and customer-facing teams?*
Four revenue and front-office patterns are listed. First drafts of RFPs and proposals are a big lever if revenue is project-based. The others are sales call summaries with CRM hygiene, support ticket triage with first-response drafting, and quoting for configured or complex products.

*Does the sector change the answer?*
It does for the operations patterns, which the skill labels sector-dependent. They are SOP and quality documentation generation, scheduling and dispatch for field services and logistics, and code generation and review for software portfolio companies.

*What does it mean if a manager says "first we'd need to..."?*
When that phrase begins the answer to whether a use case can be piloted in 30 days, the skill rules that the use case is not a quick win.